Three to five years of results, stated in millions of dollars ($M), summarize a company's past performance in an equity research initiation report. Revenue is paired with a growth percentage. Gross Profit, EBITDA and Net Income are each paired with a margin percentage, and free cash flow (FCF) is the last row. The sample layout closes with a last-twelve-months column labeled LTM. This table is Income Statement Highlights in the initiating-coverage report template from Anthropic's anthropics/financial-services repository.